**Filling in the digest placeholders for an MCP tunnel release**

Commands for verifying a Claude Enterprise MCP tunnel release contain the placeholders `<chart-digest>`, `<gateway-digest>` and `<client-digest>`, each replaced by a value beginning with `sha256:`. Copying those values from the registry is risky, since an outdated release that was signed would still verify successfully. The digests and the chart version should come from the MCP tunnel releases page, which also publishes an updated `--certificate-identity-regexp` value if the signing identity changes.